**We tagged our projects with cost codes. Where do the totals show up?**

Open the spend by project or tag page under **Organization settings** in claude.ai, at https://claude.ai/admin-settings/usage/projects, and group by your tag key. The tag key is the category you report on, such as `cost_code`, so grouping by it adds up Claude Enterprise usage and cost for each value. Two projects that both carry `CC-4410` contribute to one `CC-4410` total.

That page's totals also include tags on chats and sessions. Account for this if you compare the page with a report that you build in your own systems. The Admin API that sets project tags is in beta.